**Q: We're on Claude Models on Google Cloud (Anthropic managed) with Legacy ZDR. What's the route to EFS, and is it retroactive?**

The route is a new workspace. While creating it, select **Enterprise Frontier Safeguards**. Organizations with Legacy ZDR (Zero Data Retention) on Claude Platform on AWS follow the same step.

It isn't retroactive. Enterprise Frontier Safeguards (EFS), which is in beta, starts applying when your configuration takes effect, so traffic sent before that moment is not covered. Data that was written earlier stays in the place where it was written until it expires.